Before approving an AI assistant for his team, the general counsel of a construction firm lists three worries: citations nobody has checked, privilege lost through a slip, and a letter going out before anyone meant to send it. The README of the `litigation-legal` plugin, part of Anthropic's anthropics/claude-for-legal repository, addresses each one.

According to the README, citations are tagged by source, so the user knows which ones came from a research tool and which ones need checking. Privilege markers are applied conservatively so that nothing is waived by accident. Consequential actions, which the README names as filing, sending and executing, are gated behind explicit confirmation. These guardrails support the lawyer's review and do not remove it: the README calls every output a draft for attorney review, not a legal conclusion.